A team lead at a small game studio has tried coding assistants that sit idle until somebody types a prompt. He wants work to begin without anyone starting it by hand, yet he doesn't want his programmers interrupted at every step. Cosmos by Harness, a software factory platform powered by Claude, is built around events. According to its Claude Marketplace listing, its agents wake when something happens, and the listing names two such events: a ticket being assigned and a pull request opening. Once awake, the agents do the work. Engineers are brought in only at checkpoints, and the customer is the one who sets those checkpoints. For the studio, assigning a ticket would be enough to start an agent, and the programmers would be called in just at the points the lead had chosen.